**Our Claude workspace already holds months of data. Will adding a customer-managed key cover all of it, and can we back out later?**

A customer-managed encryption key (CMEK) protects data written after the key takes effect, so don't count on it for what was stored earlier. This holds when you attach the key to a workspace on Claude Platform and when you add it to the organization on Claude Enterprise.

You can't back out. Once attached, the key can't be removed or replaced.

On Claude Platform there is one more effect to plan for: attaching the key locks the workspace's data retention setting. Confirm that the retention setting is the one you want, and that you've picked the right key, before you attach it.